Leftover reasoning from another model is the wrong suspect when a Claude API request fails right after a model change, because unreadable thinking blocks are dropped and cause no error. Inspect the thinking setting first, as the new model may not accept that thinking type. Then compare the system prompt, tools and earlier messages with the previous request: on a model with preserved thinking, a difference there fails the prefix check. Either problem can surface as a 400 error.